`GET /tile/entries/{index}` returns an entry bundle from the Access Transparency transparency log (beta, Compliance API). The bundle holds leaf bytes, where a leaf is the deterministic serialization of an event's documented fields. Its sibling `GET /tile/{level}/{index}` returns a Merkle hash tile. `GET /checkpoint` gives the latest signed checkpoint, a short text stating the log's origin, size and root hash, and `GET /keys` gives the verifier key set. Entry bundles, tiles and checkpoints all follow the C2SP tlog-tiles wire format exactly. The paths sit under `https://api.anthropic.com/v1/compliance/transparency_log/`.